Because a Claude Code routine's bearer token is shown once and can never be looked up afterward, it has to be copied at the moment it appears. The token lets an outside system start the routine, a saved configuration in Claude Code on the web, by calling the experimental fire endpoint. Obtaining it takes four steps: edit the routine, click **Add another trigger** beneath **Select a trigger**, pick **API**, and in the modal window click **Generate token**.